Managing Claude Code hooks from within VS Code became possible through the extension's command menu on September 11, 2026. As of version 2.1.269, a hook in user, project, or local settings could be created, changed, or deleted there, while hooks from managed settings, a plugin, or the session could not be modified. The interface that provided this is the Hooks dialog.